**Is silently retrying without the token harmless?**

*When a fallback credit token can't be used, my wrapper just drops it and resends. Users never notice. I assumed the worst case is losing the credit.*

The cost can be higher than that. If server tools ran before Claude's refusal, a retry without the token runs those tools again and bills them again. This comes up in fallback credit (beta, header `fallback-credit-2026-07-01`) when server tools ran and the request also set an output format or forced a tool: the token can't be redeemed in either retry form and has to be discarded. In that situation, don't hide the outcome. Show your caller either the cost of the repeated tool run or the error.